**Keeping a Claude Code conversation for later**

Picking up earlier work, branching to test another approach, and moving between tasks all depend on Claude Code having kept the conversation. It does so by storing each conversation on the local machine as the work happens and linking it to the project directory it belongs to. Claude Code's name for such a saved, directory-bound conversation is a session.